Learning by review rather than by first drafting is one option a supervisor can choose for routine client letters in a law school clinic. With that option, the `client-letter` skill in Anthropic's legal-clinic plugin (GitHub repository anthropics/claude-for-legal) has Claude write the letter and mark items the student should review, and the student does the editing. A supervisor's guide selects it by setting `pedagogy_posture` to `assist`; the other two values are `guide` and `teach`.